**Q: Top expected outcome from AI agents?**

Speed. In the 2026 State of AI Agents Report on claude.com, 44% of respondents said their organization expected increased efficiency or faster task completion from AI agents over the next 12 months, the most common measurable outcome named. Higher quality or accuracy of outputs came second at 37%. Improved customer satisfaction or experience followed at 35%, improved employee productivity or capacity at 34%, and cost savings or reduced operating expenses at 32%. The report's heading for this finding calls efficiency gains "the primary unlock from AI agents." All of these numbers are expectations reported in the survey rather than measured results.